Every product listing that Ingrid gets from an AI chatbot for her handmade candle shop reads flat. Her habit is to send one request, glance at the reply, and then rewrite the whole thing herself, which saves her almost no time.

The Description-Discernment loop is the part of the AI Fluency 4D Framework that targets this problem. The framework has four competencies: Delegation, Description, Discernment and Diligence. As the Claude Academy course "AI Fluency for small businesses" teaches it, the loop formed by Description and Discernment drives higher-quality outputs through back-and-forth collaboration with the AI. For Ingrid, that means continuing the exchange over several turns instead of abandoning it after the first draft. She can practice with Claude, Anthropic's AI assistant, or with another language model, since the course's principles and skills apply across different AI systems.